**Clearer signals for oversized conversations and diffs in Claude Code**

Three size- and failure-related situations got clearer messages in Claude Code 2.1.216. If a diff is too large to review, the error lists the configured limits, the measured size of the diff and the files contributing most to it; that error belongs to `/ultrareview`. If a conversation has grown past the context window, an explicit warning appears in `/context`. If compaction fails, the result of `/compact` is displayed as an error.